A head of analytics at a retailer has spent years setting up who can see which tables in her data platform. Before adding an AI model, she asks whether that setup carries over and how the new workloads might be paid for.

For Snowflake customers, Omar Bed-Mohamed, Director, Enterprise Technology Partnerships at Snowflake, addressed both points in Anthropic's September 23, 2026 article. "Claude runs directly in Snowflake, so our customers' governance, context and permissions are already in place as the foundation for trusted insights on day one," he said. On payment, he said that Claude Marketplace lets "customers direct part of their Anthropic commitment straight to Snowflake for AI workloads." That route requires an Anthropic commitment and was in limited preview at that date, so she would check eligibility with her account team or submit a request.